**Durable deliverables in long-running Claude Tag work**

For long-running work in Claude Tag (Claude in Slack), the definition of done, meaning the task's stated end condition, should include getting the deliverable somewhere durable. There are three typical ways: Claude posts the file to the thread, pushes the branch or opens the draft pull request. These steps should happen as Claude goes, so write them into the task as part of what finishing the job requires.